**Q: I mounted our GitHub repo in a Claude Managed Agents session. Does the agent have to search the file tree before it knows which skills are in there?**

No search is needed. When the session starts, the harness scans the repository's root `.claude/skills/` directory and places each skill's name, description and sandbox path in the agent's system prompt. A skill here is a directory containing a `SKILL.md` file of instructions. Mount `anthropics/claude-cookbooks`, ask an agent running `claude-sonnet-5-5` "What skills are available to you in this repo?", and it names `cookbook-audit` and the path of its `SKILL.md` from the prompt alone. Managed Agents uses the `managed-agents-2026-04-01` beta, and repository skills are discovered only on Anthropic-hosted (`anthropic_cloud`) environments, since self-hosted sandboxes don't clone GitHub repositories.